Stray quotation marks around an identifier keep breaking the second step of a wedding-planning app's provisioning script. The developer creates an agent with the `ant` CLI and then trims the quotes with `sed`.

Two global flags replace the trimming. `--transform id` selects one field of the response with a GJSON path expression, and `--raw-output` prints the string without JSON quotes, like `jq -r`. Agents are in beta, so the command sits under `beta:`.

```bash
AGENT_ID=$(ant beta:agents create \
  --name "My Agent" \
  --model '{id: claude-opus-5-6}' \
  --transform id --raw-output)
```

`AGENT_ID` now holds the new agent's bare ID. Don't substitute `--format raw`, a separate option that prints the response body's raw JSON bytes. If the transform matches nothing in the response, the command exits with code 1, but the agent has still been created.